**How do I archive a dream through Google Cloud?**

*Our Claude access is the Anthropic-managed setup on Google Cloud. Where do the project and workspace go when I archive a dream, and how do I authenticate?*

Both go in the URL. On Google Cloud (Anthropic managed), you authenticate with a gcloud access token and send an empty POST:

```bash
curl https://claude.googleapis.com/v1/projects/$ANTHROPIC_GOOGLE_CLOUD_PROJECT/locations/global/workspaces/$ANTHROPIC_GOOGLE_CLOUD_WORKSPACE_ID/invoke/v1/dreams/$DREAM_ID/archive \
    -X POST \
    -H 'Content-Length: 0' \
    -H 'anthropic-version: 2026-10-21' \
    -H 'anthropic-beta: dreaming-2026-04-21' \
    -H "Authorization: Bearer $(gcloud auth application-default print-access-token)"
```

The call hides the dream from the default list and can't be undone. Cancel a `pending` or `running` dream first, or you'll get a 400 error. The Dreams API is in research preview.